**Choosing the right request form for Update a Memory: Claude API, AWS or Google Cloud**

The beta Update a Memory operation is `POST /v1/memory_stores/{memory_store_id}/memories/{memory_id}`, where `memory_store_id` (`memstore_...`) is the store holding the memory and `memory_id` (`mem_...`) is the memory to change. The base URL and the authentication depend on the platform. All three calls below send `anthropic-version: 2026-10-21` and `anthropic-beta: agent-memory-2026-07-22`.

**Calling the Claude API directly.** Use `api.anthropic.com` with the API key as a bearer token. An `anthropic-workspace-id` header is optional.

```bash
curl https://api.anthropic.com/v1/memory_stores/$MEMORY_STORE_ID/memories/$MEMORY_ID \
    -H 'Content-Type: application/json' \
    -H 'anthropic-version: 2026-10-21' \
    -H 'anthropic-beta: agent-memory-2026-07-22' \
    -H "Authorization: Bearer $ANTHROPIC_API_KEY" \
    -d '{}'
```

**Using Claude Platform on AWS.** The host includes the AWS region, and curl signs the request with SigV4 using AWS credentials. This call also passes the session token and the workspace ID as headers.

```bash
curl https://aws-external-anthropic.$AWS_REGION.api.aws/v1/memory_stores/$MEMORY_STORE_ID/memories/$MEMORY_ID \
    -H 'Content-Type: application/json' \
    -H 'anthropic-version: 2026-10-21' \
    -H 'anthropic-beta: agent-memory-2026-07-22' \
    --aws-sigv4 "aws:amz:$AWS_REGION:aws-external-anthropic" \
    --user "$AWS_ACCESS_KEY_ID:$AWS_SECRET_ACCESS_KEY" \
    -H "x-amz-security-token: $AWS_SESSION_TOKEN" \
    -H "anthropic-workspace-id: $ANTHROPIC_AWS_WORKSPACE_ID" \
    -d '{}'
```

**Using Google Cloud (Anthropic managed).** The host is `claude.googleapis.com`. The project and the workspace are part of the URL, with location `global`, and the usual `/v1/memory_stores/...` path follows `/invoke`. The bearer token comes from `gcloud`.

```bash
curl https://claude.googleapis.com/v1/projects/$ANTHROPIC_GOOGLE_CLOUD_PROJECT/locations/global/workspaces/$ANTHROPIC_GOOGLE_CLOUD_WORKSPACE_ID/invoke/v1/memory_stores/$MEMORY_STORE_ID/memories/$MEMORY_ID \
    -H 'Content-Type: application/json' \
    -H 'anthropic-version: 2026-10-21' \
    -H 'anthropic-beta: agent-memory-2026-07-22' \
    -H "Authorization: Bearer $(gcloud auth application-default print-access-token)" \
    -d '{}'
```

In these calls the workspace travels as a header on AWS and as a URL segment on Google Cloud. Replace the empty `{}` body with the fields to change, such as `content` or `path`.